The Claude Console action **Delete encryption key** works on Claude's side of a customer-managed encryption key (CMEK) setup. The key itself lives in your key management service (KMS), and Claude stores just a record that points to it. This action deletes that record, which is different from deleting the key in the KMS. It can't be undone, and it is permitted only while no workspace uses the key. An archived workspace still counts as using it.